Short demos of a textile mill's pattern-export agent never hold more than a dozen screen captures. Production jobs will hold thirty or more, all taken from a large design monitor, and the engineer wants to know whether an image size that passed in testing stays safe.

It may not. Once a Claude API request contains more than 20 images, every image in it faces a stricter limit on width and height. A capture that is acceptable in a 12-image request can exceed the limit in a 21-image one.

For Claude's computer use tool, screenshots of 1920x1080 or smaller fit the stricter limit. If the mill's captures are larger and exceed it, the engineer should resize them before the first time they are sent, starting from turn one. After resizing, the application keeps the scale factor, because Claude's coordinates refer to the pixels of the screenshots it received.